The page claude.ai/k12districts is where an administrator applies for a Claude for Teachers organization for a US K-12 school or district. The applicant confirms that they're authorized and accepts three documents: the US K-12 Terms of Service, the US K-12 Public Sector Addendum, and the US K-12 Data Processing Agreement. Goodstack, Anthropic's partner, then confirms the affiliation with the school or district. Once approved, the applicant gets an email link to the new organization.